A forum tool tags incoming posts with Claude Haiku 5.5. Its developer copies a request template from another service, including a list of backup models for refusals, and every call fails with a 400 `invalid_request_error` of this form:

```text
'{model}' does not support the `fallbacks` parameter.
```

That parameter drives server-side fallback, the Claude API beta (header `server-side-fallback-2026-07-01`) that retries a refused request on another model. The error appears when a request lists fallback models for a model that has none, and Claude Haiku 5.5 is such a model.

Choosing different entries won't help, since there are none to choose from. The developer should remove `fallbacks` from the request and handle any retry after a refusal in the tool's own client code.